The Sign-up page for Claude Platform on AWS, reached from the service page in the AWS Console, presents three documents: Anthropic's End User License Agreement, the AWS Privacy Notice, and the AWS Customer Agreement. Select the agreement checkbox and click **Continue**. AWS then takes a few minutes to handle the AWS Marketplace subscription; remain on the page showing **Sign-up in progress** until the automatic redirect. If Anthropic has extended a private offer to your organization, the Console looks it up and prompts you to accept it in AWS Marketplace.